Before moving to another computer, a Claude for Government user should export every design and slide deck worth keeping from Claude Desktop. The reason is that the zip file carrying the user's data to the new machine does not include them. Items made with Design and Slides, a beta feature that administrators enable for Claude Desktop 6.6395.0 and newer, are stored on the user's computer and can be opened only on that computer.